Version 1 of an existing agent can be named explicitly when a Claude Managed Agents session is created under the `managed-agents-2026-04-01` beta. A plain ID string has no room for a version number, so the developer passes an object with the type `agent`, the ID and the version. Both the object and the bare string `"agent_abc123"` are accepted values of the `agent` field on `POST /v1/sessions`.

```json
{
  "agent": { "type": "agent", "id": "agent_abc123", "version": 1 },
  "environment_id": "env_abc123",
  "async_tools": { "type": "enabled" }
}
```